When a new Claude Desktop release adds a setting, an administrator can often put it in a Claude apps gateway policy's `desktop` block without upgrading the gateway first. Whether that works depends on the Claude Code version the gateway runs. Most brand-new keys work without an upgrade on v2.1.295 or later, while most new sub-keys nested in an already known key need v2.1.321 or later. This covers most additions rather than all of them: a new choice in a known key's fixed list of values, for example, still causes a boot failure.